**Q: I copied everyone's Claude Desktop folders to a share before changing the Windows package. Can I leave the copy there, and just copy it back myself if something breaks?**

Neither is advisable. A backup of the user data folders of Claude Desktop on third-party (3P), meaning `C:\Users\<user>\AppData\Local\Claude-3p` and `C:\Users\<user>\AppData\Local\Packages\Claude_pzs8sxrjxfjjc\LocalCache`, contains full conversations and sign-ins. It needs three protections: encrypt it, restrict who can access it, and delete it once you no longer need it. An unencrypted copy on a widely readable share fails the first two, and leaving it there indefinitely fails the third.

As for restoring, contact your Anthropic representative when you need to restore from the backup.